Opt-in for each request or on by default: giving Claude the ability to read URLs works one way or the other on Claude Platform, depending on the product. Managed Agents takes the default-on approach, since adding the agent toolset brings page and PDF retrieval along with it, already enabled. The Messages API takes the opt-in approach. There, the request lists the tool in `tools`, and options including domain lists, `max_content_tokens`, `citations` and `max_uses` are written on that same definition. In both products the feature is the web fetch tool, named `web_fetch`.